Moving every repository grant into a pipeline may leave some work to do by hand. A Claude Enterprise organization can script changes to the GitHub repositories that Claude uses from Slack with the beta Claude Tag API, but the script won't cover every case. Part of the plan has to be editing in claude.ai, because that is the one place where certain Bundles (the objects that grant Claude repository access) accept changes. They are known as Bundles that the API can't change.